Sometimes a delegated task heads so far in the wrong direction that a fresh start makes sense. The failed attempt still shows something about what the prompt needed, so the user can halt the work, improve the prompt with that knowledge, and begin again. Stopping and restarting a run in this way is available in Claude Cowork when the run is substantially off, and it does not require waiting for Claude to finish.